**Troubleshooting: wrong names or order when installing the FHIR Developer agent skill**

*Situation.* A developer wants the FHIR Developer agent skill in Claude Code and is unsure whether the commands were entered correctly.

*Check the order.* Adding the marketplace comes before installing the plugin. The correct sequence is:

```
/plugin marketplace add anthropics/healthcare
/plugin install fhir-developer@healthcare
```

If only the second line was entered, go back and run the first, then install.

*Check the names.* Three identifiers are involved, and they are easy to mix up. The plugin that carries the skill is `fhir-developer`. The plugin marketplace that distributes it is `healthcare`. The place from which that marketplace is added is `anthropics/healthcare`. The add command uses the last of these, and the install command joins the first two as `fhir-developer@healthcare`.

*Check that the skill matches the task.* The skill's specialized knowledge concerns the HL7 FHIR R4 standard for healthcare data exchange. It includes resource structures and cardinality rules, which state whether a field is required or optional. It also includes RESTful API patterns and validation implementation patterns. A request such as asking Claude Code which fields of a FHIR R4 resource are required, or how to implement validation for one, falls within the knowledge that the skill provides.